**How the RevenueCat plugin connects**

The RevenueCat plugin for Claude Code, which manages a RevenueCat in-app purchase backend, connects to the RevenueCat MCP server and uses OAuth for that connection. According to the plugin's listing in the Claude marketplace, the connection gives the developer full control over six kinds of RevenueCat resources: projects, apps, products, entitlements, offerings, and webhooks. The listing adds that this works "without leaving your development workflow."